# Glossary: membership terms in the Claude Enterprise Admin API

These terms describe how people and permissions are represented when a Claude Enterprise (claude.ai) organization is managed through the Admin API.

**Member.** A person who belongs to the organization. There are two ways in: accepting an invite, or using the organization's single sign-on where that is configured.

**Invite.** An offer of membership. Creating one through the API emails the recipient. Its status starts as `pending` and changes to `accepted` when the person agrees, or to `expired` once `expires_at` has passed. The server chooses that expiry time.

**Seat.** One unit of a finite pool of purchased places, on plans that work that way. A seat is taken as soon as an invite is pending, before anyone has joined. It goes back to the pool when the invite is withdrawn, when the invite expires, or when the member is later removed.

**RBAC.** Role-based access control. The abbreviation appears in paths such as `/v1/organizations/rbac_groups` and in the scope names `read:rbac_groups` and `write:rbac_groups`.

**Group.** The link between members and custom roles. Ownership sits with the parent organization and every organization under it, so no single organization has a group to itself.

**Key reach.** The set of groups an Admin API key can touch. A single-organization key is allowed to hold both group scopes and sees the groups available to its organization. A key that works across all organizations sees every group.

**`source_type`.** A field on each group that records where the group came from. The value `direct` identifies a group created in claude.ai, and `scim` identifies one provisioned by the organization's identity provider.